**Q: Can one pass over a Claude stream both show text live and leave me with the complete message, or does that take two loops in Go?**

One loop does both in the Anthropic Go SDK. Start with an empty `anthropic.Message{}`, feed it each event through `Accumulate`, and print the text deltas, the incremental pieces of text, as they arrive. Here `params` is an `anthropic.MessageNewParams` value:

```go
stream := client.Messages.NewStreaming(context.TODO(), params)

message := anthropic.Message{}
for stream.Next() {
	event := stream.Current()
	err := message.Accumulate(event)
	if err != nil {
		panic(err)
	}

	switch eventVariant := event.AsAny().(type) {
	case anthropic.ContentBlockDeltaEvent:
		switch deltaVariant := eventVariant.Delta.AsAny().(type) {
		case anthropic.TextDelta:
			print(deltaVariant.Text)
		}
	}
}

if stream.Err() != nil {
	panic(stream.Err())
}
```

Keep both error checks: the one on `message.Accumulate(event)` inside the loop and the one on `stream.Err()` after it.